**Code review turned up `claude-opus-4-5` in one service and `claude-opus-4-5-20251101` in another. Is one of these a typo?**

Neither is a typo. Both strings are valid names for Claude Opus 4.5 on the Claude API. The longer one, with the date suffix, is the model ID, and the shorter one is the alias:

```text
Model ID: claude-opus-4-5-20251101
Alias:    claude-opus-4-5
```

Both names use hyphens in the version number (`4-5`) rather than a dot. The ID differs on some other platforms, Amazon Bedrock among them, so don't assume these strings carry over everywhere. While you have those files open, note that Claude Opus 4.5 is deprecated and retires on January 22, 2027, with Claude Opus 5.6 as the recommended replacement.